**Q: Which Claude model was the turning point for Jane Street's agents?**

Claude 3.7 Sonnet. Anthropic's case study on the trading firm Jane Street reports that when the firm adopted Claude 3.7 Sonnet, it saw a step-change in how its agents performed on long, multi-step tasks. In practice, the agents could carry a task from start to finish without stopping partway through or needing rework. Before that, Jane Street's developers had spent years struggling to build agents that could finish research tasks on their own across large datasets, and their early attempts were frustrating and inconsistent.